**Code review: my authorize URL**

*My Sign in with Claude redirect sends `client_id`, `redirect_uri`, `scope`, `state`, and `code_verifier`. Good enough?*

Four parameters are missing, and one must come out. Remove `code_verifier`: the Proof Key for Code Exchange (PKCE) verifier never belongs in the authorization URL. Add `response_type`, `nonce`, `code_challenge`, and `code_challenge_method`. The query string for `https://auth.claude.com/oauth/authorize` then holds eight parameters:

| Parameter | Value |
|---|---|
| `response_type` | `code` |
| `client_id` | your app's client ID |
| `redirect_uri` | your callback URL |
| `scope` | for example, `openid email` |
| `state` | new random value |
| `nonce` | new random value |
| `code_challenge` | `S256` hash of the verifier |
| `code_challenge_method` | `S256` |

Your back end sends the verifier later, in the code exchange. The service is in beta, so parameters can change.